**Returning `[]` and `None` when Claude finds no violation**

An empty list for categories and `None` for the explanation are what a caller gets back from Anthropic's Python moderation functions when Claude reports that a message is acceptable. Actual values are extracted only if the verdict is positive, and they are read with `.get()`:

```python
violated_categories = assessment.get("categories", []) if contains_violation else []
explanation = assessment.get("explanation") if contains_violation else None
```

Here `assessment` is the parsed JSON from a Claude API response, and the condition `contains_violation` is set beforehand from `assessment["violation"]`. Both `moderate_message` and `moderate_message_with_definitions` handle the verdict this way.